A property manager has run one enormous chat with an AI model for three months. She pastes in long building manuals, mentions a key repair deadline halfway through one of them, and assumes that a second chat opened last week knows the history. The answers have become unreliable.

Her habits match all of the conditions that Claude Academy's AI Capabilities and Limitations course places in the limitation zone of Working Memory. That term refers to the model's context window, a fixed-size workspace outside of which it can't attend to anything. The limitation zone covers very long documents or conversations, expecting continuity across sessions, and burying critical information in the middle of long input. She can break the manuals into chunks, move the deadline to the top of what she pastes, and supply the needed history again in each new conversation.